The 3D Terrain Design for Games plugin, found on the Claude marketplace, includes two components. The first is Pagespool for 3D Terrain, which connects to api.pagespool.com. The second is named 3d-terrain-design-for-games, a lowercase, hyphenated form of the plugin's own title. The plugin as a whole supplies the landscapes of real places for games.